**Q: I just want to try the Claude Code Base Action quickly. Pasting my API key straight into the workflow YAML for now is fine, right?**

It is not. The Claude Code Base Action README warns: "Never commit API keys directly to your repository! Always use GitHub Actions secrets." A key typed into a workflow file is exposed, and the README marks this pattern as wrong:

```yaml
# ❌ WRONG - Exposes your API key
anthropic_api_key: "sk-ant-..."
```

The correct pattern keeps the key in a repository secret and has the workflow reference it by name:

```yaml
# ✅ CORRECT - Uses GitHub secrets
anthropic_api_key: ${{ secrets.ANTHROPIC_API_KEY }}
```

With the second form, the committed file contains only the secret's name, `ANTHROPIC_API_KEY`, and not the key itself.